**Q: I counted six skills in the Enginy plugin for Claude. Did I get that right, and what are they called?**

Yes, the Enginy plugin's Claude marketplace listing shows six skills. Three of them build AI-driven content or data: `ai-message-builder` writes a personalized email for each prospect, `ai-research-builder` researches every company on a list with one question, and `ai-snippet-builder` personalizes one line across a sequence. The other three deal with lists and campaigns: `build-targeted-lead-list` finds prospects, `campaign-angle-finder` compares three ways to approach the same buyer, and `campaign-performance-analyzer` finds where a campaign loses prospects. The plugin also includes a connector named Enginy, which is listed in addition to these six skills.